**Credentials in `otlpHeaders`**

`otlpHeaders`, the routing header key for the telemetry export in Claude Desktop on third-party (3P), does pass a credential to the collector if one is set from an MDM profile, the local configuration file, or the organization's own bootstrap server. The app doesn't encrypt that value on the device. The Enterprise Admin Console behaves differently: it refuses to save a credential that it recognizes in `otlpHeaders`, such as an `Authorization` header.